**Meaning of `responded` on a closed Safety Case**

*Q: Case file shows `closed`. What proves it was our response that landed?*

Look at `status.reason.type` in the Safety Case file. In Enterprise Frontier Safeguards (beta), Anthropic rewrites that file in your Case bucket after it reads a valid response file from your team, and the value `responded` is the confirmation that Anthropic has received your response. The two fields look like this, with the rest of the file left out:

```json
{
  "status": {
    "type": "closed",
    "reason": { "type": "responded" }
  }
}
```

Code that reads this field should handle `status.reason` being `null`, which can happen even if Anthropic has your response. On Claude Platform, the Safety Cases API always gives a reason.